When a shell script sends the first message to a Claude Managed Agents session (beta) and only then starts listening, the earliest events never show up in its output. The cause is that the event stream in Anthropic's `ant` CLI carries only what is emitted once it is open. The fix is an ordering rule called stream-before-send: run `ant beta:sessions:events stream` first, and call `ant beta:sessions:events send` with the kickoff message afterward.